**A gateway URL that Claude Code doesn't pick up**

When a cloud gateway address placed in server-managed settings or in the Windows HKCU registry never reaches the `/login` screen, the location is the cause: Claude Code ignores it in both. The address belongs in a machine-level managed source, which means a policy helper, the Windows HKLM registry, the macOS plist, or `managed-settings.json`. User settings work too, but only from Claude Code v2.1.295 on and only on a machine that has no such managed source. These rules govern the key `forceLoginGatewayUrl`.